# Pass or fail? Grading three candidate MCP tunnel server certificates

This exercise is for Claude Enterprise MCP tunnels that use your own certificates. Assume that the certificate authority (CA) is already confirmed active on the tunnel. Each candidate is tested with OpenSSL 3 in the directory that holds `ca.crt`, `tls.crt` and `tls.key`, with one of the routes' hostnames in place of `docs.abc123.tunnel.anthropic.com`:

```bash
openssl verify -CAfile ca.crt -no-CApath -no-CAstore -x509_strict -purpose sslserver \
  -auth_level 2 -verify_hostname docs.abc123.tunnel.anthropic.com tls.crt
openssl x509 -in tls.crt -noout -ext subjectAltName
[ "$(openssl x509 -in tls.crt -noout -pubkey)" = "$(openssl pkey -in tls.key -pubout)" ] && echo "key matches"
```

**Candidate A.** The first command prints `tls.crt: OK`, and the third prints `key matches`. The tunnel has two routes, but the second command shows a `DNS:` entry for just one of them and no wildcard. *Fail.* Each route's hostname, or the wildcard for the tunnel domain, must appear as a `DNS:` entry.

**Candidate B.** Trust and hostnames look right. The third command asks for a passphrase and then prints `key matches`. *Fail.* The key result counts only when no passphrase prompt appears.

**Candidate C.** The output shows `tls.crt: OK`, a `DNS:` entry with the wildcard for the tunnel domain, and `key matches` with no prompt. *Pass.* Trust, hostnames and key are all present.

Two results out of three are not enough. For A and B, the next move is the same: compare both certificates, the CA's and the server's, with the certificate requirements, and issue a server certificate that passes.